An intake coordinator at a small plan explains that there is no tidy table. Claims arrive as long coded text files from the clearinghouse, and she wonders how anyone would turn those into rows.

These are X12 837 files, and the LOAD-CLAIMS guide of the fraud-detection skill in anthropics/healthcare has a route for them. Claude asks for one file, any recent 837P or 837I, and reads the start of it:

```
head -c 50k file.x12
```

It looks at the ISA/GS/ST envelope and at three loops: 2300 for the claim, 2400 for the line and HI for diagnoses. The converter for this format is `ingest.js`, which walks the loops and fills the canonical tables. Loop 2300 goes to `claims`, 2400 SV1/SV2 goes to `claim_lines`, and HI goes to `claim_dx`. The coordinator only has to supply that one recent file to start.